To put Claude's between-tool-call notes on screen with the Messages API, an app reads them from thinking blocks and shows any block whose text is not empty. In Python, that check looks like this:

```python
for block in response.content:
    match block.type:
        case "thinking" if block.thinking:
            print(f"Update: {block.thinking}")
```

Those blocks carry text when the request includes the `thinking-display-updates-2026-08-18` beta and passes `thinking={"type": "adaptive", "display": "updates"}`. The notes are called progress updates, a beta feature on select models including Claude Sonnet 5.5, and the setting is `thinking.display` with the value `"updates"`.